Carrying context from one conversation to the next is the stated purpose of two things an AI assistant can keep: a contact book and a set of notes. The assistant maintains these itself, alongside its email, text and iMessage channels. Both come with Inkbox, according to that plugin's listing in the Claude marketplace.